David Humphreys, CEO of the shingle manufacturer TAMKO Building Products, holds that AI's real value lies in improving the processes that run a business and not in office productivity. He told Anthropic, "If you're using AI mostly to write emails and summarize reports, you're leaving money on the table." Acting on that view, TAMKO chose the four business levers with the biggest payback: reliability, inventory, R&D and pricing. At the time of the interview, pricing was the lever TAMKO was headed to next.